**Glossary: terms in the Claude Managed Agents memories API**

The entries below describe the contents of a memory store, the workspace-scoped memory in Claude Managed Agents that persists across sessions. These endpoints are in beta and use the header `anthropic-beta: agent-memory-2026-07-22`.

**Memory.** One text document in a store, capped at 100KB. All memory operations sit beneath `/v1/memory_stores/{memory_store_id}/memories`.

**`path`.** The location at which CreateMemory places a new memory. Creation is the write that selects its target by path.

**`mem_...` ID.** The identifier of an existing memory. UpdateMemory selects its target by this ID and not by path.

**ListMemories.** The operation behind `GET /v1/memory_stores/{memory_store_id}/memories`. Two filters, `path_prefix` and `depth`, narrow what comes back.

**`MemoryPrefix`.** The second item type in a ListMemories response, whose type is `Memory | MemoryPrefix`. Code that loops over the results cannot treat every item as a `Memory` and needs a branch for each type.

**`view`.** A parameter on the list endpoints with two values, `"basic"` and `"full"`. It determines whether the `content` field of each memory is populated.

**`precondition`.** An optional object that makes an update depend on the memory's content hash:

```json
{"precondition": {"type": "content_sha256", "content_sha256": "<expected hash>"}}
```

UpdateMemory is the only operation that accepts it; CreateMemory does not. When the hash differs from the stored content's hash, the update is refused with `409` `memory_precondition_failed_error`.